Claude for Government, Claude via Amazon Bedrock in AWS GovCloud, and Claude via Google Vertex with Assured Workloads are all FedRAMP High, according to Anthropic. FedRAMP is a certification for cloud services. The level differs for Amazon Bedrock in the AWS US East/West regions, which supports FedRAMP Moderate.